**Timeline: a live outage with the claude-tag-oncall plugin**

This sequence shows how two skills of the claude-tag-oncall plugin (Anthropic's claude-tag-plugins repository, for @Claude in Slack) act in a new incident channel that was plainly opened for a live outage.

**Claude's first turn.** `incident-init` runs automatically, as it does once in any new incident or alerts channel that is not already set up as a team's monitoring channel. It loads the oncall memory (the shared notes saved at team setup), picks the owning team, and posts one short "what's broken / what I can reach" message.

**The handoff.** Because the outage is plainly live, `incident-init` passes to `incident-investigate` immediately, unasked. In a quieter channel it would hand off if something was asked and otherwise wait.

**The checks.** `incident-investigate` restates the symptom, then looks at three things in parallel: what changed, where errors concentrate, and paging history.

**The interim update.** A bold `**TL;DR:**` header sits over at most two short sentences, followed by the one or two leads in progress, three at the outside. If a chart or flow chart explains or evidences the cause, it is rendered to an image and posted as its own message.

**The final report.** The full ranked report and its tables are held for the `🏁 [Investigation complete]` post, which includes a chart of the key signal and/or a mechanism diagram by default. In a dedicated incident channel this post also goes to the channel's top level. In a monitoring channel it would stay in the alert's thread.

**The fix.** The skill proposes a fix, carries it out on a person's confirmation, and verifies before/after.